Two jobs remain after financial instructions are added to a Claude agent's system prompt. First, put a human approval step in front of every call to a money-moving tool, whether the agent runs on Claude Managed Agents or elsewhere, since prompt text influences Claude without blocking anything. Second, try the agent on the tasks it normally performs, because the added wording may shift its handling of everyday work as well. Both apply to Anthropic's "Payments, account numbers, and financial records" block, which is guidance and nothing stronger.